A law firm's summary of a rule, an aggregator's listing or a commentator's account is one step removed from the regulator that issued the material. Such an item should not be treated as authoritative until it has been traced back to the regulator's own publication. The reg-feed-watcher skill in the regulatory-legal plugin (Anthropic's claude-for-legal repository) records this distinction in its Regulatory Source Catalog, which calls the regulator itself Primary and those summarizers Secondary.